# Input that Claude Code refuses

Claude Code reports a specific error when the input it receives is missing, blank, or too long without a line break. The three cases are easy to confuse in a script, so each is described separately here.

**Missing input.** When Claude Code runs with the `--print` flag, the prompt has to arrive by one of two routes: standard input (stdin) or a prompt argument on the command line. Both of these commands supply one:

```bash
claude --print "Summarize what this project does"
echo "Summarize what this project does" | claude --print
```

With neither route used, the run fails with `Input must be provided either through stdin or as a prompt argument when using --print`.

**Blank input.** Supplying something isn't enough if it consists only of whitespace. Claude Code has two messages for this: `Error: Input contained only whitespace` and `Blank prompt — the message was only whitespace, so nothing was sent to the model.` The second wording makes the outcome explicit, which is that the model never received the message.

**Unbroken input.** A program that feeds Claude Code stream-json input has a length limit to respect between newlines. Once the input runs past 256M characters without one, Claude Code fails with `Error: stream-json input carried over 256M characters with no newline`. The condition has two parts, the character count and the absence of a newline.

The wording therefore identifies what to inspect. The first error points at how the command was invoked, the second pair at the content of the prompt, and the last at how the stream-json input is divided into lines.